**Our team builds on Claude Platform and manages everything in the Claude Console. Can we use the Plugins API to fetch plugin archives?**

No. Anthropic's Plugins API, including its Download Plugin Version Archive endpoint (`GET /v1/organizations/plugins/{plugin_id}/versions/{version}/content`), is available only to Claude Enterprise organizations. Claude Platform organizations, the ones run through the Claude Console, cannot use it. A second exclusion applies as well: organizations with HIPAA readiness enabled do not have the Plugins API. To call it, an organization has to be a Claude Enterprise organization and must not have HIPAA readiness turned on.